The Zoho Books plugin for Claude records customer payments and expenses, and it accepts several of them in a single request. According to the plugin's Claude marketplace listing, Claude records each payment against the right invoice. The listing titles this feature "Record payments and expenses" and presents it among the everyday accounting tasks that a user handles by chatting with Claude.